**Fix the image or fix the numbers? Designing around Claude's resizing**

*Planning a redaction overlay with the Claude API. What are my options for making boxes land on my own file?*

You have two, and you need one whenever Claude would resize the image, because its coordinates are pixel positions in the image after resizing to the model's native resolution. The most reliable is to resize before uploading, so that your image is exactly what Claude processes and coordinates map one-to-one. When you can't pre-resize, rescale what comes back, using the resized dimensions. This Python example covers a 1920×1080 screenshot, which a standard-resolution-tier model resizes to 1456×819:

```python
x, y = 728, 273              # returned by Claude
orig_x = x * 1920 / 1456     # 960.0
orig_y = y * 1080 / 819      # 360.0
```